**A short glossary for per-session data in self-hosted Managed Agents sandboxes**

Claude Managed Agents is in beta (header `managed-agents-2026-04-01`) on the Claude API and Claude Platform on AWS. These terms come up when a spawn script or the SDK poller launches one sandbox per session on your own infrastructure.

**File reference.** A pointer to where a session's input data lives, such as an S3 path or a commit SHA. References are needed because Anthropic mounts neither files nor GitHub repositories into a self-hosted sandbox. You record the location on the session, and your launch code uses it to fetch the content.

**`metadata`.** The session field in which file references are stored. The C# and Go SDKs capitalize the name as `Metadata`.

**Work item.** The unit that is claimed from the environment's work queue. It includes the session ID and leaves out the session's metadata.

**Session ID.** The link between a claimed work item and that session's files. A spawn script or `--on-work` handler substitutes it for `{session_id}` in `GET /v1/sessions/{session_id}`, and the returned session holds the references in `metadata`.

**`workspace:developer`.** The default scope of Workload Identity Federation, the mechanism through which a workload trades its identity token for a Claude API access token. Set up federation with this scope when you want a token for a cURL request that creates a session with file references in `metadata`.

**`ANTHROPIC_AUTH_TOKEN`.** An environment variable from which such a cURL request can read its access token. Wherever the variable is set, it outranks your federation settings, so defining it beyond the one shell that runs the request is a mistake.